**`diagnostics` is null. Broken?**

Beta Messages API, `POST /v1/messages`. The `diagnostics` field in my response keeps coming back `null`. Why?

**Answer:** A `null` there is expected in two situations. The response's `diagnostics` field holds request-level diagnostics, and it is `null` when your request did not supply `diagnostics` at all. It is also `null` when your request did supply `diagnostics` and the API detected no prompt-cache divergence. To work out which case you are in, check the request body you sent. If `diagnostics` is missing from it, that accounts for the `null`. If it is present, the `null` tells you that no divergence was found, and there is no cache miss reason to read.